**Q: I'm new to the `ant` command-line tool for the Claude API. I'd rather use an API key than sign in through a browser. Is that possible, and where does the key go?**

Yes. Besides the browser sign-in (`ant auth login`), the `ant` CLI accepts an API key as a credential. It looks for the key in the `ANTHROPIC_API_KEY` environment variable, so once that variable is set in your shell, `ant` commands can pick the key up from there.

If you don't have a key yet, get one from the Claude Console at https://platform.claude.com/keys/api-keys. Then put it in the variable:

```bash
export ANTHROPIC_API_KEY=sk-ant-api03-...
```

Replace the placeholder with the full key from the Console.